**How to turn a list of hashes into message objects with v2 of the Claude Ruby SDK**

Suppose an application keeps conversation turns as Ruby hashes and is upgrading to SDK v2, which uses Claude API version `2026-10-21`.

```ruby
turns = [
  { role: :user, content: "Hello, Claude" }
]
```

**Step 1: decide whether you need objects at all.** Messages written as hashes are unchanged in v2, so this list can stay as it is.

**Step 2: if you convert, splat the hash.** `Anthropic::MessageParam` is now a union of three role classes, and its `new` method accepts keywords only. It returns an instance of the class for the given role.

```ruby
objects = turns.map { |hash| Anthropic::MessageParam.new(**hash) }
```

**Step 3: handle bad roles.** `MessageParam.new` raises an `ArgumentError` when `role:` is missing or is something other than user, assistant, or system. A hash with a gap in it fails at this point.

**Step 4: skip the union when the role is known.** For a fresh user turn, build the class directly and leave out `role:`.

```ruby
objects << Anthropic::UserMessageParam.new(content: "Hello, Claude")
```

**Step 5: read the role through the method.** An instance built with `.new` returns `nil` for `message[:role]`, while `message.role` still gives the role.

```ruby
roles = objects.map(&:role)   # was: objects.map { _1[:role] }
```

The same gap appears in `to_h`, whose result has no `:role` key. If you turn objects back into hashes for another pass through step 2, add the role from `message.role`, or the next `MessageParam.new(**hash)` raises an `ArgumentError`.